**The Not copied to your storage value**

**Not copied to your storage** is a value of the optional **Safety Case and Transcript storage** setting in a Claude Platform workspace that uses Enterprise Frontier Safeguards (beta). The setting determines where Anthropic sends Transcripts and Safety Cases for your team to read. Left at this value, it gives your team Safety Cases only if your organization has access to the Safety Cases API. You can select your bucket for the setting during setup or at a later time.